Whenever doubts arise about its Claude-based router, a homebrewing-supplies shop pastes in whichever ticket happens to be newest. The checks cannot be compared with each other, and the strange tickets rarely get tried.

Two dedicated test sets replace this habit. The first is a set of standardized inputs, run periodically, that measures classification consistency: whether Claude classifies similar tickets the same way over time. Consistency is crucial for routing reliability, and the target rate is 95 percent or higher.

The second set holds edge cases, meaning unusual or complex tickets, such as a message that mixes a cracked fermenter, a recipe question and an address change. Here the developer measures routing accuracy and aims for at least 80 percent.

The shop keeps the two scores apart, since one tracks steadiness on fixed inputs and the other tracks correctness on hard ones.